### Why was Claude Sonnet 5.5 deployed the way it was?

**Question.** Before my team adopts a model, I write a short review covering two things: how it was tested for safety, and what was decided about deploying it. For Claude Sonnet 5.5, do I need to track down two separate documents?

**Answer.** One document covers both. The Claude Sonnet 5.5 system card contains the model's safety evaluations along with the deployment decisions made for it. You can read it at https://www.anthropic.com/document/claude-sonnet-5-5-system-card. The address is on www.anthropic.com rather than platform.claude.com. Note in your review that this card is specific to Claude Sonnet 5.5 (`claude-sonnet-5-5` on the Claude API), which is a legacy model; Claude Sonnet 5.6 is the current Sonnet model.